**Q: Our ads get clicks but hardly any sales, and I can't tell where people fall away. Does the Adspirer plugin for Claude have something for that?**

Yes, the `adspirer-analytics-attribution` skill addresses this problem. It is part of the Adspirer Marketing Analytics plugin, and it diagnoses attribution and the conversion funnel across channels. Attribution concerns where conversions are credited. The skill looks at three things: which channels receive credit for conversions, where the funnel drops, and why ads may not convert. Its description names a user asking why ads are not converting as a case for using it. Like the rest of Adspirer Marketing Analytics, it works on a read-only basis.